Asking a Lead is how an active contributor to a Model Context Protocol (MCP) group's discussions gets listed as a Participant. The tier above works differently. For a sustained contributor with demonstrated expertise, the route is a nomination process, in which an existing member of that tier or a Lead makes the nomination. The status gained through that process is called WG Member.